Name a file for its contents before uploading it to the Files API for use in Claude Managed Agents (beta), because the name helps the agent work out what the file is. For example, in Python:

```python
file = client.files.upload(file=Path("warehouse_inventory.csv"))
```

Choosing a sandbox location is up to you, and skipping it puts the file at `/mnt/session/uploads/<file_id>`. The optional setting for that location is `mount_path`, called `mountPath` in Java and PHP and `MountPath` in C# and Go.